**Troubleshooting: the Claude Console won't publish or save a Linked billing app**

These entries apply to Linked billing apps in the Claude Platform OAuth beta, which bill requests to organizations that customers link.

**Publishing is blocked.** Look for unsaved changes on the app's tabs, since the Console requires them to be saved first. Then confirm that client authentication is set up, which publishing also requires. After that, click **Submit for review** on the app's page. The dialog box can display **Prove your domain** (add the TXT record, click **Check**, click **Continue** at **Proven**), **Include your connectors**, and a checkbox to accept terms. Finish with a second **Submit for review**.

**The homepage doesn't qualify.** It has to be on a domain of your own, which excludes a hosting service's shared domain. Set it on the **Appearance** tab or in the **Prove your domain** checklist step. You need the ability to change its DNS records unless your organization proved the domain earlier.

**A redirect URI is on the wrong host.** Take the homepage's hostname and drop a leading `www.`. Each redirect URI belongs on that hostname or a subdomain, so a homepage at `https://www.example.com` allows `auth.example.com`. Local URIs such as `127.0.0.1` are among the exceptions.

**An edit allowed in testing is refused in review.** For an app in testing, the Console checks for proven domains only at publishing. With the status at **In review**, it rejects any change that leaves the homepage or a non-local redirect URI off your organization's proven domains, and it doesn't ask you to prove one. Wait for the review to end.

**The status reads Not approved.** You can't republish the app yourself. An approved app reads **Active** instead, with **Who can link** set to **Any Claude user**.